`organization_role` is an optional body parameter of Create Service Account (`POST /v1/organizations/service_accounts`) in the Claude API. It sets the org-level role of the new service account, a named workload identity, to either `"developer"` or `"admin"`, and it defaults to `"developer"`. Creating an `admin`-role service account may require an interactive credential, meaning a user OAuth token or a Console session.

```json
{
  "name": "ci-deploy-bot",
  "organization_role": "admin"
}
```